Every time Tomás's agent wants to look up a Linear issue, his backend catches the request, calls Linear, and hands the answer back. The relay code keeps growing, and all it does is forward traffic.

His Claude Managed Agents app is using custom tools for a job better suited to an MCP toolset, which connects the agent to an external server implementing the Model Context Protocol. With a toolset, the agent calls tools on that server directly from inside its sandbox. Anthropic proxies the calls, the server responds, and the agent keeps going, with no round-trip through Tomás's application.

This is the reason to choose an MCP toolset over custom tools: the agent needs a SaaS API and the application has no need to route each call. The exception is a service reachable only from inside his own network, which still calls for a custom tool.